**Q: I'm building a live preview on `client.messages.stream()` in Python, and I've been gluing the chunks together myself to show everything so far. Does the SDK already track that?**

It does. A `MessageStream` in the Anthropic Python SDK supplies both the delta (the newest fragment) and a snapshot (everything accumulated up to now). Each text `content_block_delta` event from the API produces a `text` event, with the fragment in `event.text` and the running text in `event.snapshot`. Each JSON `content_block_delta` event produces an `input_json` event, with the fragment in `event.partial_json` and the running JSON in `event.snapshot`.

```python
async for event in stream:
    if event.type == "text":
        event.text  # " there"
        event.snapshot  # "Hello, there"
    elif event.type == "input_json":
        event.partial_json  # ' there"'
        event.snapshot  # '{"message": "Hello, there"'
```